Tomasz has an empty panel in his C++ Windows app for a fitness studio and wants the instructor's video to show up in it with as little code as possible.

The Zoom Video SDK's Canvas API does this, as shown in the Zoom plugin's Windows Video SDK page. Starting from an `IZoomVideoSDKUser`, he calls `GetVideoCanvas()` to obtain an `IZoomVideoSDKCanvas*`, then passes his window handle, an aspect option and a resolution to `subscribeWithView`. The SDK renders directly to that window.

```cpp
IZoomVideoSDKCanvas* canvas = user->GetVideoCanvas();

ZoomVideoSDKErrors err = canvas->subscribeWithView(
    hwnd,
    ZoomVideoSDKVideoAspect_PanAndScan,
    ZoomVideoSDKResolution_Auto
);

if (err == ZoomVideoSDKErrors_Success) {
    // SDK is now rendering to the window
}

// To stop
canvas->unSubscribeWithView(hwnd);
```

The return value is a `ZoomVideoSDKErrors`, and `ZoomVideoSDKErrors_Success` means the subscription worked. Calling `unSubscribeWithView` with the same handle ends the rendering.